# Worked example: moving a Claude Desktop gateway off Bedrock's Converse API

Priya manages an LLM gateway that forwards Claude Desktop traffic to Amazon Bedrock through the Converse API. In Auto mode, the provider is supposed to review Claude's actions and return verdicts, but Converse doesn't carry that review. She can send requests in the InvokeModel format or point the gateway at an endpoint implementing the Anthropic Messages API, such as Amazon Bedrock Mantle. She picks InvokeModel.

That choice requires one rule. Bedrock reads betas from the `anthropic_beta` body field, not the `anthropic-beta` header, so her gateway places `dangerous-tool-use-2026-09-03` or `dangerous-tool-use-2026-10-15` in that field whenever the header carries either value.

To test, she notes the UTC time and opens a new Code session locally, not on an SSH host, with a model that supports Auto mode and the permission mode on **Auto**. She asks Claude to create a file outside the project folder. A card with **Continue** appears, and she selects it because the result may be written only after she responds. Had the action or turn failed, she would still have exported the diagnostic report.

Her report, which covers streamed responses only, has two new `cli_api_auto_mode_server_check` lines, each with a `state` and a `switch` in `data`; a `reason` appears only sometimes. The first is `requested`, meaning the session asked for the review. The second, `verdict`, is the result and shows that the gateway passes the review through. No `no_verdict` line appears; she would have resolved one first.

Her users can choose among several models, so she repeats the test for each. Every run gets a new session, since a session logs each kind of line only once.